**Q: Checking my understanding of Zoom AI Services Scribe: one short clip should use fast mode, and an archive of stored recordings should use batch mode. Correct?**

Yes. The `scribe` skill in the partner-built Zoom plugin for Claude describes two processing modes and divides them that way. Fast mode suits one short file and is a synchronous request to `POST /aiservices/scribe/transcribe`. Batch mode suits stored archives or large sets of files and starts with an asynchronous job submitted to `POST /aiservices/scribe/jobs`.

The skill's own scenarios include on-demand clip transcription after a user uploads one recording, and batch transcription of stored S3 call archives. It also prefers batch mode for larger or less predictable media, even a file within fast mode's formal size limit.